A records analyst at a federal agency has a backlog of files that are unclassified but still marked for controlled handling, and she wants to know whether an AI model may read them. The category is Controlled Unclassified Information (CUI). Anthropic says most CUI can be processed in a FedRAMP High environment, FedRAMP being a certification for cloud services.

There are three routes to such an environment. One is Claude for Government, Anthropic's FedRAMP High offering. The others are Claude through Amazon Bedrock and Claude through Google Cloud Vertex AI, where the FedRAMP High options are Bedrock in AWS GovCloud and Vertex with Assured Workloads. Anthropic's word is "most," so the statement does not cover every kind of CUI. For ITAR-controlled data, Anthropic directs customers to Claude through Amazon Bedrock in AWS GovCloud (US).